**Worked example: a newsletter drafted from a long report**

Priya writes a monthly newsletter and wants an AI model to draft it from a lengthy report. She applies the Working Memory lesson in Claude Academy's AI Capabilities and Limitations course, which covers the context window, the fixed-size workspace that a model can attend to.

She starts by writing a short standard that a stranger could grade against: "Under 400 words. Opens with the finding that matters most to customers. Uses no internal team names." She sends the bare request and saves the draft. In a fresh conversation she repeats the request with last month's best issue and her style guide supplied upfront. Scoring both drafts against her standard shows her how much the context was worth.

Next she tests for "lost in the middle", the risk that a model overlooks a key instruction buried midway through a long document. Halfway down the report is a note saying to use the revised sales figure. She asks a question whose right answer depends on that note, moves the note to the very top, asks again, and sets the answers side by side.

Her routine then uses three strategies. She front-loads the style guide and the note about the figure. She chunks the work, handling the report one part at a time. She re-supplies her standard when she begins a new part.

In the 4D framework that the course references, Working Memory is what Description acts on. Priya's choices about structuring context, front-loading and starting fresh all come from knowing how the window works.